A board-game café runs several agents that answer rules questions from one shared set of notes, plus a single agent whose job is adding new games. The notes keep multiplying, and nobody can tell which agent is responsible, since all of them were allowed to write.

With Claude Managed Agents, the shared notes are a memory store (beta), and a store is attached to a session with either `read_only` or `read_write` access. The rules-answering sessions merely look things up, so `read_only` covers their needs. Reserve `read_write` for the sessions that really add memories, here the cataloging agent. With fewer writers, growth toward the store's 10,000-memory limit is easier to trace to its origin. Attaching a store goes through the session endpoints, which use the `managed-agents-2026-04-01` beta header.